**Q: Setting up the Claude Office add-in with Bedrock, and our idTokens are `.us`-issued. Which issuer should the AWS OIDC identity provider trust?**

Configure it with the `.us` issuer, not the `.com` one. For deployments made with the claude-for-msft-365-install plugin that use Bedrock or workload identity federation (WIF), an idToken issued from the `.us` side carries this issuer:

```
https://login.microsoftonline.us/{tenant}/v2.0
```

Your AWS OIDC identity provider must be set up with that value. It matters because, with `entra_sso=1` in the manifest, Bedrock uses the user's Entra ID token as the STS web identity.